**Get RBAC Group with curl**

Get RBAC Group, a Claude API endpoint for Claude Enterprise organizations only, can be called from a shell with curl:

```bash
curl https://api.anthropic.com/v1/organizations/rbac_groups/$RBAC_GROUP_ID \
    -H 'anthropic-version: 2026-10-21' \
    -H "Authorization: Bearer $ANTHROPIC_API_KEY"
```

The command uses two shell variables. `RBAC_GROUP_ID` holds the ID of the RBAC (role-based access control) Group and fills the `rbac_group_id` path parameter. `ANTHROPIC_API_KEY` holds the API key, which is sent as a bearer token. The call returns the matching group as an `RBACGroup` object.